**Chat or Cowork on an older Claude Desktop**

*Our Claude for Government install of Claude Desktop is older than version 4. Which mode should I use for what, and why can't one teammate click Cowork at all?*

Pick one before you type. Chat covers questions, web searches, and attached files, while Cowork is for working in a folder. In versions before version 4, the two appear either as tabs at the top of the sidebar, next to Code, or as a choice in the message box. When Cowork is a tab, your projects are on that tab.

As for your teammate, being unable to select Cowork means they don't have it on that computer. The organization's owner is the person to ask about a missing feature.